A hospital outpatient coder is clearing a backlog and reaches a catheterization from several months ago. The narrative mentions a guide wire and a sheath, and she wants the device codes checked against the day of the procedure rather than today.

Devices like these take HCPCS Level II codes, which are one letter plus four digits and cover items that CPT does not. The procedure-coding skill in Anthropic's anthropics/healthcare repository gives Claude two calls for them:

1. Call `search_codes` with the supply, device, drug, or service name, passing the encounter date as `as_of`.
2. Confirm the code with `validate_code`, using the same `as_of` date.

In her case Claude searches for the guide wire and the sheath with the catheterization date in both calls. The tools belong to the `hcpcs_codes` MCP connector, which the skill's README lists as required: the skill will not propose Level II codes from memory.